Which operating numbers matter ahead of an earnings report depends on the company's sector. A retailer's preview looks at same-store sales, traffic and basket size, while an industrial company's looks at backlog, book-to-bill, and price versus volume. A Tech/SaaS company is watched on annual recurring revenue (ARR), net retention, remaining performance obligations (RPO) and customer count. Claude takes these pairings of sector and metric from the earnings-preview skill, part of the earnings-reviewer plugin in Anthropic's anthropics/financial-services GitHub repository.